Picture an agent on AWS that needs a new operator rule halfway through a Managed Agents session. The agent's own `system` field cannot change during a session, so the rule has to arrive as a mid-conversation system message, delivered by a `system.message` event. Amazon Bedrock (bedrock-runtime) offers no Managed Agents listing for this feature; its support is limited to the Messages API called with InvokeModel. The platform that fits is Claude Platform on AWS, where Managed Agents and the Messages API each have the status Available.